Before a law department adds a new tool, its operations manager has to write down what the tool contains and which outside service it talks to. The lawyers have asked him for the GC AI plugin from the Claude marketplace.

His inventory has five entries. One is a connector named Gc AI, which connects to app.gc.ai. The other four do the legal work. The first, ask, poses a legal question grounded in the user's GC AI knowledge base. The second, organize-matter, groups documents into a GC AI project, also called a matter. The third, review-document, reviews one or more documents against a GC AI playbook and summarizes the findings. The last, gc-ai-analyst, autonomously runs a complete GC AI legal task end to end and reports back with cited findings.